**Q: Can I stop developers from opening extra readable paths in the Claude Code sandbox without also wiping out the paths they've blocked themselves?**

Yes. Set `sandbox.filesystem.allowManagedReadPathsOnly` to `true` in your organization's managed settings:

```json
{
  "sandbox": {
    "filesystem": {
      "allowManagedReadPathsOnly": true
    }
  }
}
```

Claude Code then respects only the `filesystem.allowRead` paths that come from managed settings, so a developer's own `allowRead` entries are no longer honored. The deny side is untouched: `denyRead` still merges from all sources, which means the paths developers deny in their own files stay in effect. The key is managed-only, so putting it in a user or project settings file has no effect.